# Annotated listing: a recipe-card parser in the Claude Rust SDK

The program below asks `claude-opus-5-6` to describe a dish as JSON. It relies on structured outputs, which make a Claude API response follow a supplied JSON schema, and it writes that schema as raw JSON with no Rust struct behind it.

```rust
use anthropic::{
    Client,
    types::messages::{JsonOutputFormat, MessageCreateParams, MessageParam, Model, OutputConfig},
};
use serde_json::{Value, json};

#[tokio::main]
async fn main() -> anthropic::Result<()> {
    let client = Client::from_env()?;

    let format = JsonOutputFormat::new(json!({
        "type": "object",
        "properties": {
            "dish": { "type": "string" },
            "vegetarian": { "type": "boolean" },
        },
        "required": ["dish", "vegetarian"],
        "additionalProperties": false,
    }));

    let question = MessageParam::user("Describe this card: lentil soup, no meat or stock cubes.");
    let params = MessageCreateParams::builder()
        .model(Model::ClaudeOpus5_6)
        .max_tokens(1024)
        .messages([question])
        .output_config(OutputConfig::new().format(format))
        .build();
    let response = client.messages().create(params).await?;

    let card: Value = response.parse_output()?;
    println!("{card:#}");
    Ok(())
}
```

**Imports.** `Client` comes from the crate root, and five request types come from `types::messages`. The `serde_json` crate provides the `json!` macro for writing the schema and `Value` for holding the result.

**Entry point.** `#[tokio::main]` lets `main` be async, and the return type `anthropic::Result<()>` allows the `?` after each SDK call.

**Builder chain.** The model, token limit, messages and output config are set in turn before `.build()`. The schema reaches the request in two steps: `JsonOutputFormat` wraps it, and `OutputConfig::new().format(...)` takes that wrapper.

**Reading the answer.** `parse_output()` is a method on the response. The annotation `Value` asks for generic JSON, which fits here because no Rust type mirrors the schema.

**If the schema grows.** A constraint that the API doesn't support, such as `minimum` on a servings count, shouldn't be sent as is, since unsupported features return a 400 error. Passing the schema through `anthropic::json_schema::transform()` first moves such constraints into the field descriptions.